Before a local MCP server goes into an MCPB package, it can be exercised on its own, since its code is an ordinary stdio MCP server. Launching `server/index.js` directly over stdio lets a developer poke at it with no bundle involved. The build-mcpb skill from the anthropics/claude-plugins-official repository does this with the MCP inspector:

```bash
npx @modelcontextprotocol/inspector node server/index.js
```